A service app that asks Okta for a Claude API federation token and is refused may be missing one of three things. The custom authorization server may have no scope that the app can request. The server may lack an access policy with at least one rule letting the app request that scope. Or the `client_credentials` request may leave the scope out, which Okta answers with a rejection. Workload Identity Federation with Okta needs all three in place around a granted scope, for example `anthropic.access`.